`user:read:admin` is the Zoom classic OAuth scope described as "View all user information". According to the classic scopes reference in the Zoom plugin for Claude (anthropics/knowledge-work-plugins), its associated APIs are the same 15 that `user:read` lists. Among them are Get a user, List users, Get user settings, Get a user presence status and Get a user's token. The description of `user:read`, by comparison, is "View your user information".